An MCP server author deciding between keeping webhook subscriptions in memory and storing them durably makes that choice through a single value. In-memory state pairs with brief lifetimes, which ensure that clients are not orphaned by a crash and that resources do not leak when a client disappears. Long or unlimited lifetimes oblige the server to persist each subscription for as long as it promised. In the Events Extension (SEP-3415, Final, created 2026-10-05), that value is the granted TTL, or time-to-live.